**Q: We launch our Claude customer service chat next week, and guardrails are the item most likely to get cut. Are they really necessary?**

Keep them. Anthropic's customer support agent guide, whose example bot runs on `claude-opus-5-6`, describes Claude as inherently resilient to misuse, out-of-scope queries and inappropriate responses. It still treats preventing those three risks as important when deploying a chatbot, especially in customer service, and recommends strengthening guardrails on both sides of the conversation.

Input guardrails deal with what users send; input validation is one method. Output guardrails deal with what the bot says: grounding responses with fact-checking and citations, avoiding unauthorized contractual commitments, filtering competitor mentions, keeping the style consistent, and removing personally identifiable information unless it is explicitly required and authorized.